Clicking the left mouse button through the Claude Messages API can target either of two places. If the input supplies a `coordinate`, the click lands on that (x, y) pixel position; if `coordinate` is left out, it lands wherever the cursor currently is. The tool with this behavior is `left_click`, a member of the `computer` toolset, and the object that describes its input is `ComputerLeftClickInput`.

```
name: "left_click"
input: ComputerLeftClickInput
```